**Who can add a new Claude Console Workspace, and how**

Adding a space for a new API use case in a Claude Console organization is restricted to one role: Organization Admin. Someone with that role logs in, opens platform.claude.com/settings/workspaces, and begins the creation flow. The form asks for two things, a name and a color, and the color serves to make the Workspace recognizable in the Console. The button that opens the form and the button that finishes it carry the same label, "Create workspace".